**Code review: two List Invites requests for a Console organization**

A teammate submitted this script to report on invites through the Claude API's List Invites endpoint (`GET /v1/organizations/invites`). The organization is a Console organization.

```bash
# 1. Invites for privileged roles
curl -G https://api.anthropic.com/v1/organizations/invites \
    --data-urlencode 'roles[]=owner' \
    -H "Authorization: Bearer $ANTHROPIC_API_KEY"

# 2. Invites still waiting for an answer
curl https://api.anthropic.com/v1/organizations/invites \
    -H "Authorization: Bearer $ANTHROPIC_API_KEY"
```

**Comment on request 1.** The values that `roles[]` accepts vary with the organization type, and `owner` is not on the list for this one. Console and API organizations accept `user`, `developer`, `billing`, `admin` and `claude_code_user`. The report is meant to cover admin and billing invites, so repeat the parameter. Multiple values are OR'ed, and an invite matches when its `role` equals either one.

**Comment on request 2.** The comment promises waiting invites, but omitting `statuses[]` brings back `pending`, `accepted` and `expired` invites together. Those three words are also the values the filter accepts, and like `roles[]` it is repeatable with OR logic. Only `pending` is needed here.

**Comment on headers.** Bearer authentication matches the documented example. The `anthropic-version` header is optional for this endpoint, so its absence is not a bug, but the documented example sends `2026-10-21` and the revision follows it.

```bash
curl -G https://api.anthropic.com/v1/organizations/invites \
    --data-urlencode 'roles[]=admin' \
    --data-urlencode 'roles[]=billing' \
    -H 'anthropic-version: 2026-10-21' \
    -H "Authorization: Bearer $ANTHROPIC_API_KEY"

curl -G https://api.anthropic.com/v1/organizations/invites \
    --data-urlencode 'statuses[]=pending' \
    -H 'anthropic-version: 2026-10-21' \
    -H "Authorization: Bearer $ANTHROPIC_API_KEY"
```